**Q: Our users are stuck on an older MCP client that opens with `initialize`. Which servers can it still talk to?**

Two kinds. Your client is legacy in Model Context Protocol terms: revision `2025-11-25` or earlier, with a session established by the `initialize` handshake. It works with a dual-era server, one that supports both legacy versions and the modern per-request `_meta` versions (`2026-07-28` and later). That server answers `initialize` and serves the client according to the legacy revision they negotiate. It also works with a legacy server, following the legacy revision's own rules, which the `2026-07-28` versioning rules leave out of scope. A modern-only server is the one kind it fails against.